A Claude Code tool call can finish without the tool running and without some hooks ever seeing it. This happens when a mod, meaning a plugin with code that executes inside Claude Code, supplies the answer to the call on its own. The hooks that get skipped are the ones scheduled after the last mod: `PreToolUse` hooks defined by plugins or in any settings file other than managed settings. A check that has to run ahead of mods belongs in a managed `PreToolUse` hook.